Updating Claude Code is the remedy when an image error such as `Image was too large` keeps coming back. Older versions had problems that caused these errors to repeat. One example: before v2.1.166, a pasted image could stay in the conversation, and the same error then showed up on every subsequent message. Other causes of repeated image errors affected versions before v2.1.299.